# Troubleshooting System Prompts in Amazon Bedrock Converse Calls

A system prompt is the instruction text that sets Claude's role for a conversation. When calling Claude on Amazon Bedrock from Python with `client.converse`, check these causes if it isn't working as intended.

**The value has the wrong shape.** The `system` parameter expects a list of dictionaries with `"text"` keys. Wrap the prompt accordingly:

```python
response = client.converse(
    modelId=model_id,
    messages=messages,
    system=[{"text": system_prompt}]
)
```

**The prompt text is empty.** An empty string is not allowed as a system prompt; at least one character is required. Look for a placeholder variable that was never filled in. If a request needs no system prompt, leave `system` out of the call entirely.

**The code puts a `system` role inside `messages`.** This pattern often comes from code written for Anthropic's Claude API, where some Claude models accept mid-conversation system messages, meaning a message with the `system` role added to the `messages` array in place of editing the top-level field. Amazon Bedrock does not offer that feature. Move the instructions into the top-level `system` parameter and send it on each `converse` call.

**The code tries to switch instructions midway through one message list.** A single request carries one top-level `system` value, and it cannot change partway through that request's `messages` list. To use different instructions, make a new request with a different `system` value, since changing it between requests is allowed.